Code of Federal Regulations is abbreviated CFR, Informed Consent Form ICF, and Institutional Review Board IRB. The International Council for Harmonisation is ICH, and Good Clinical Practice is GCP. Instructions for Use appears as IFU, Premarket Approval as PMA, Investigational Device Exemption as IDE, and Investigational New Drug as IND. These nine regulatory terms are among the sample entries in `04-protocol-operations.md`, the file that defines Step 4 of the clinical trial protocol skill in Anthropic's life-sciences repository on GitHub.